**Q: Our legal team gets asks from all over the place, some in Slack, some in Teams, plenty by email. My understanding is that Sandstone is meant for that kind of mix rather than a single channel. Have I got that right?**

Yes, that matches how Sandstone presents itself. Its listing on the Claude marketplace says that when a legal request comes in from Slack, Teams, email or anywhere else the business works, the legal team starts with full context instead of from scratch. Sandstone pairs this claim with its description of the product as one system connecting every request, document, company and person tied to legal work. The three named channels are examples, since the listing extends the claim to anywhere else the business works.